**A failed run that rules nothing out**

Each eval run in a Claude cost search should shrink the set of configurations left to test. A miss on the least capable tier at low effort does that poorly, since a stronger tier and a higher effort both remain uphill candidates and choosing between them means paying to try each. Starting from the strongest cost-plausible tier at low effort, either outcome eliminates part of the grid. For this reason the staircase walk over model tier and effort enters at the top-left corner and not the bottom-left one.